**Q: If something probably happened but no document shows it, does /chronology (litigation-legal plugin) fill it in?**

No. The /chronology skill in the litigation-legal plugin of Anthropic's anthropics/claude-for-legal repository tells Claude not to invent events that the sources lack. An event stays out of the chronology if it is not in the documents and is not captured as a fact in `matter.md`, the matter's own file, or in the plugin configuration. The chronology does have a "Gaps" section, which lists date ranges with no events, expected but missing events, and unreadable sources. An undocumented event might be called out there as missing.